For a Claude Managed Agents session to inherit a setting from the referenced agent version, the key has to be left out of the override. Sending it as `null` (or `[]` for a list) does something else: the session starts with that setting removed. Removal applies in full to `system` and `skills`. It never works for `model`, and it may produce a 400 for `tools` or `mcp_servers`. These rules govern `agent_with_overrides`, used in the Python SDK below to drop skills and keep the rest.

```python
session = client.beta.sessions.create(
    agent={"type": "agent_with_overrides", "id": agent.id, "skills": []},
    environment_id=environment_id,
)
```